**Changing, deploying and testing the scheduled Sentry triage agent**

Getting a new prompt or model into scheduled runs of Anthropic's Sentry triage quickstart takes an edit to `agents/sentry-triage.md` followed by another run of `./agents/setup.sh`, which both publishes the edit and re-pins the deployment. To test the agent by hand, one command streams a session and saves `TRIAGE_REPORT.md` in `reports/<session_id>/`:

```bash
uv run python run_now.py
```

The deployment itself is first created from the three IDs in `claude-lock.json`, with `CLAUDE_DEPLOYMENT_ID` added to `.env`, by this command:

```bash
uv run python deploy.py
```